**Which task and project apps ship with the productivity plugin? Is Wrike one?**

Wrike is not among the included servers; it is listed as another option. For the project tracker category, written `~~project tracker` in the plugin's files, the productivity plugin in anthropics/knowledge-work-plugins includes servers for Asana, Linear, Atlassian (Jira/Confluence), monday.com and ClickUp. Its CONNECTORS.md then names Shortcut, Basecamp and Wrike as other options. That makes five included servers and three listed alternatives. The placeholder stands for whichever tracker you connect, and any project tracker with an MCP server can fill it.